A patch to a music-practice coach stops it from injecting a reminder each turn and stripping it afterwards. The author believes this helped, and the reviewer asks for evidence.

On Claude Haiku 5.5 through the Claude API, preserved thinking invalidates every `thinking` block after an edited turn, and a stripped reminder is such an edit. A fix is verified by isolating that single change and comparing two numbers before and after it: break share (the share of conversations with a break) and first-break turn. Where an eval exists, its score is reported too, and the diff is tagged *applied and measured*.

Better break numbers do not settle a fix that affects model behavior. If such a fix has no eval, it is tagged *needs an eval*, safety fixes aside. A fix not yet applied is tagged *proposed*, with its expected effect.